**We run a gateway that resells Claude API access to many customers. If one of them misbehaves, does our entire organization take the hit?**

It doesn't have to. User profiles, launched on October 20, 2026, let you tell Anthropic which of your end customers each API request is for. Once requests are attributed that way, a safety enforcement action can apply to that one end customer instead of your whole organization.

The feature fits anyone who operates a platform or gateway, or who resells API access, so your gateway is a direct match. You work with profiles through the `/v1/user_profiles` endpoints, which both the SDK and the `ant` CLI support.